**Claude Code v2.1.349 and additional `api_request` events**

Starting with v2.1.349, Claude Code logs requests that earlier versions sent but never logged. The extra OpenTelemetry `api_request` events fall into two groups: cancelled or failed responses, which are marked with `request_status`, and background requests such as model validation, quota checks, and API key checks. After an upgrade, dashboards can therefore show higher request counts, token totals, and costs.